# Worked example: finding out which plugins an organization uses

Priya is an Owner of a Claude Enterprise organization. She wants to know which plugins her colleagues use in claude.ai and Cowork before she revisits their availability.

She opens **Organization settings > Plugins & skills** and selects **Inventory**, the tab for reviewing plugins and skills, setting availability and adding the organization's own plugins. The table is long because it combines the organization's uploads and marketplace syncs, plugins from Anthropic's catalogs (Anthropic's default marketplaces), and whatever members created for themselves or shared.

To narrow it, she uses the controls above the table:

1. Under **Add filter**, she picks **Type** and shows only plugins. That filter is offered on the **Inventory** tab.
2. With **Source**, she limits the table to her organization's marketplaces. The other choices are Anthropic and members.
3. She sets **Sort** to **Most users**, rather than **Newest** or **Name A–Z**.

She could also have used **Search by name**, the **Audience** filter, or **Author** under **Add filter**.

Priya then reads across the top row. **Name** identifies the plugin, and **Source** gives the marketplace or repository it comes from. **Capabilities** lists the connectors and tools it uses. **Audience** says who can use it, such as everyone or specific groups. **Users (30d)** shows 42, meaning that 42 people in her organization used it in the last 30 days.

One column reads **Version**, so she sees no scan results. The table shows **Security scan** in that position, with each item's result, only when the **Skill and plugin security scanning** switch on the **Policy** tab is on.